A startup founder leaves agent sessions running overnight and worries about the bill. Her stopgap is a timer that shuts a session down after a fixed number of hours, which tracks time and not money. She also copies skills out of a GitHub repository by hand before each run.

Version 1.22.0 of the Anthropic CLI (`ant`), released on 2026-08-06, added support for four features: session budgets, the advisor tool, pinned inference location and skills auto-loading from GitHub. Session budgets fit her spending worry, since a budget is an amount of money. In Claude Managed Agents, a budget's amount is given in cents, so "500" means $5 and not $500. Skills auto-loading from GitHub addresses the manual copying. She needs `ant` 1.22.0 or later for any of the four.